**Why does my mod's pane show above the prompt and not as a sidebar?**

On my coworker's screen, the pane from our Claude Code mod sits next to the conversation. On mine it's a box over the prompt. Did I break something?

**Answer:** Nothing is broken, because a pane has two layouts. In a wide fullscreen terminal, Claude Code draws a mod's pane as a sidebar beside the transcript. Otherwise, such as in a narrower terminal, it draws the pane as a framed region above the prompt. The sidebar needs both conditions, width and fullscreen rendering, which you turn on with `/tui fullscreen`.

When several panes are open at once, each one gets a tab that shows its title.